At least four places beyond the website privacy policy carry binding privacy commitments: sector-specific notices, in-product consent flows, app store privacy labels, and cookie consent banners or consent management platforms. Regulators are said to examine them for inconsistencies, so reviewing the policy document alone leaves most surfaces unchecked. That position, summed up as "Sweep the surfaces, not just the document," belongs to the policy-monitor skill in the privacy-legal plugin of anthropics/claude-for-legal.